Every time Daniel edits the instructions behind his recipe-summary app, he pastes in the same four recipes and judges the results by eye. He cannot tell whether last week's rewrite helped or hurt.

What he lacks is a repeatable way to test prompts, and Claude Academy teaches this in the "Prompt evaluation" module of its course "Claude with Google Cloud's Vertex AI". After an introductory lesson, also called Prompt evaluation, the module covers a typical eval workflow ("eval" is short for evaluation), generating test datasets, running the eval, model based grading and code based grading.

For Daniel, the lesson on generating test datasets speaks to his tiny sample of four recipes. The two grading lessons, one model based and one code based, speak to his habit of scoring by eye. A quiz on prompt evaluation ends the module.